Bundles fit two needs among others in Claude Tag: giving Claude the same access in several Slack channels or across a workspace, and updating the instructions that accompany a set of tools. Each Bundle is a named set of access with optional instructions for Claude. For instructions aimed at just one channel or workspace, change the Claude Tag settings instead. The Claude Tag API that works with Bundles is in beta and serves Claude Enterprise organizations only.